**Q: Our three-lawyer firm wants to start drafting with Claude. Is there one thing we should check before anything else?**

Check whether you are on Anthropic's commercial terms, with a DPA and the no-training commitment. Anthropic calls this the baseline expectation for legal technology, and it is the first item the company suggests lawyers consider. Under the commercial terms, customer content from Team and Enterprise plans, the Claude Platform and the API is not used to train Anthropic's models by default. The distinction has come up in court: *United States v. Heppner* (S.D.N.Y. Feb. 2026) turned on consumer privacy terms and the absence of attorney direction. Anthropic's suggestion is not legal advice, so have your own counsel confirm that the setup meets your obligations.